**Authentication methods and gateway limits in Claude Desktop**

The authentication method decides whether Claude Desktop shows a user's LLM gateway limits.

* Single sign-on with the organization's identity provider, or a credential helper: needs Claude Desktop 19.56994.0 or later.
* Sign-in that the gateway runs itself: the near-limit notice above the message box needs 19.56994.0 or later, while earlier versions show the limits under **Settings > Usage**.
* A static API key, or the `x-api-key` auth scheme: Claude Desktop doesn't request the limits.